When a Claude API response contains thinking, `response.Content` lists the `ThinkingBlock` items first and the `TextBlock` after them. A C# loop that handles both kinds in one pass has to work out which variant each `ContentBlock` union holds. One option is `.Value` plus `OfType<T>`; the other, shown here, is the Anthropic SDK's family of `TryPick*` methods, specifically `TryPickText` and `TryPickThinking`.

```csharp
foreach (var block in response.Content)
{
    if (block.TryPickText(out TextBlock? text))
        Console.WriteLine(text.Text);
    else if (block.TryPickThinking(out ThinkingBlock? t))
        Console.WriteLine(t.Thinking);
}
```